**Planning refusal handling for PHP on Foundry or Bedrock, Rust, and the CLI**

Expect to code your own retry for refusals if PHP talks to Claude through Microsoft Foundry or through the Amazon Bedrock `bedrock-mantle` client. Neither client offers the beta namespace that automatic retries depend on. Users of the `ant` CLI or the Rust SDK face a simpler gap: the component isn't shipped there at all. That component is the beta client-side refusal fallback middleware.